A startup founder must pick an AI model and a hosting platform for a developer tool, and she wants to see what criteria a similar company applied. Augment Code offers an example. Anthropic's case study says Augment tested multiple AI models and then chose Claude on Google Cloud for three main reasons. The first was Claude's ability to understand code, which Augment found particularly valuable. The second was security: Augment's access checks, its certification and Google Cloud's infrastructure together help protect customer data. The third was infrastructure reliability, with CTO Igor Ostrovsky calling Google's core cloud services stable. Her own shortlist can be judged along those lines, keeping in mind that the conclusion was Augment's, reached through its own testing.